Claude, when connected to trusted resources such as PubMed through MCP, is accelerating literature reviews that once took days, according to a medicines company quoted on Anthropic's Claude for Life Science Teams page. MCP is the protocol through which the company links Claude to those outside resources. The company said the time saved frees its teams to focus on advancing the science and technology that help bring medicines to patients in need.